Which flow of the Claude app was evaluated, and what did it score at baseline? Both answers belong in the repository history when an eval is stored. Once the user has chosen to commit, the `/claude-api build-eval` workflow stages the eval, updates `.gitignore`, and records the flow's name together with its baseline score in the commit message.